**Limiting what a leaked sandbox credential can do**

Anything placed inside a Vercel Sandbox is readable by an agent that runs arbitrary bash there. To stop a leaked credential from claiming another session's work, the Sandbox is handed only a credential valid for its own session: the work item's per-session `secret`, which contains a sessions token scoped to that session. The environment key is kept back in the Vercel Function. Anthropic's claude-quickstarts repository uses this arrangement in its Vercel self-hosted sandbox demo.